To track the size of shared screen content in the Zoom Video SDK for Web, an app needs the width, the height and the direction of the share. One event supplies all three whenever share dimensions change: a numeric `width`, a numeric `height` and a `type` string. The two strings allowed for `type` are `'received'` and, for the sending side, `'sended'`. The Zoom plugin for Claude, in the anthropics/knowledge-work-plugins repository, documents this event as `share-content-dimension-change`.

```javascript
client.on('share-content-dimension-change', (payload) => {
  if (payload.type === 'sended') {
    console.log(payload.width, payload.height);
  }
});
```